**Q: New to this. How do I authenticate when I call Claude's telemetry destination update on Google Cloud?**

On Google Cloud (Anthropic managed), you send a bearer token that comes from Application Default Credentials. The `gcloud` CLI prints the token, and the curl command inserts it into the `Authorization` header:

```bash
-H "Authorization: Bearer $(gcloud auth application-default print-access-token)"
```

Your shell runs the command inside `$(...)` and substitutes its output, so keep the double quotes. The header looks like the one for the direct Claude API, but the token is different: there the value is `$ANTHROPIC_API_KEY`, while on Google Cloud it is the access token from `gcloud auth application-default print-access-token`. Use it on the POST request to `claude.googleapis.com` that updates a telemetry destination, the OTLP/HTTP endpoint that receives your organization's OpenTelemetry spans.